**Why a draft is headed "research notes, review with counsel"**

A demand draft, chronology, privilege log or matter briefing headed "research notes, review with counsel" was produced for a user who identified as a non-lawyer during setup. The same documents carry the privilege header when the user identified as a lawyer. Which of the two applies depends on the answer to one question, about who will use the plugin day to day, asked in the cold-start interview of the litigation-legal plugin in the GitHub repository anthropics/claude-for-legal.